# Post-incident review: the paused agent that ran again

This is a fictional review for operators of self-hosted Claude Managed Agents, which Anthropic makes available on request through an account team.

**Summary.** An administrator paused an agent in the morning. That afternoon the team restored the previous night's database backup and brought everything up at once. The agent resumed work.

**Finding 1: the backup predated the pause.** Restoring a database discards every pause made after the backup, along with later forced stops, archives and deletes. The team should have restored, started the servers alone, paused the agent again with an administrator's credential, and allowed sandboxes to start only after that.

**Finding 2: sources of work stayed up.** The team's own workers and the applications that call the server were never stopped. Both belong in the shutdown before the restore. Workers return only after workspace retention is set to `0`. Applications return last, once a session with an agent that isn't paused has run a command.

**Finding 3: automation reversed a manual stop.** Argo CD managed the deployment with automated sync on, and it restarted a component that an engineer had stopped. Sync has to remain off until everything runs again and the tool's source matches what was deployed.

**Finding 4: a vault credential was used.** Even the correct order leaves a gap. Unfinished turns can restart as soon as the servers start, making their model and MCP calls before anyone has paused the agent again. The agent held a vault credential that it was not supposed to use even for a few minutes. Such a credential is revoked at the service that issued it, ahead of the restore.